**Is EFS something we can only pass on to customers?**

*Newbie here. We build a product on Claude and offer EFS to the businesses that use it. Meanwhile our own developers and data analysts prompt Claude all day. Do they need a different program with different terms?*

They can use the same one. Enterprise Frontier Safeguards (EFS) can cover a platform company's own engineers and analysts in addition to its customers. Staff use of Claude goes in an internal organization, separate from the organization that carries customers' traffic, and it can get EFS under the same EFS terms.

EFS is in beta. It's available under your agreement with Anthropic, such as the Internal use only terms, the Commercial Terms of Service, and the Service Specific Terms.